**Someone shows `organization_role: "user"`. Does that mean they have no special roles?**

*Reading Compliance API output and about to tell my lead this person has nothing extra assigned.*

You can't conclude that from this field. In List organization users, `organization_role` is the person's built-in membership level within the listed organization. It holds one of nine values: `admin`, `billing`, `claude_code_user`, `developer`, `managed`, `membership_admin`, `owner`, `primary_owner`, or `user`. Custom role-based access control (RBAC) role assignments are an independent axis, returned by the List roles endpoint of the Compliance API. A value of `user` therefore tells you the membership level and nothing about custom roles. Check List roles as well before you report back.